Writing a typed request builder for a bicycle-repair assistant, a developer wants a setting that picks between failing a call and carrying on when the app has changed earlier turns. The first draft puts the option at the top level, beside `model`, under a name recalled from memory.

On the Claude API the option lives in `block_binding`, an object nested inside `thinking`. Its field is spelled exactly `prefix_mismatch_behavior`, and it accepts two values. With `"error"` the request fails; with `"drop_block"` the reasoning after the edit point is lost.

```json
"thinking": {"type": "adaptive", "block_binding": {"prefix_mismatch_behavior": "error"}}
```

The setting governs the preserved-thinking check, which matches replayed `thinking` blocks against their original conversation on models such as Claude Fable 5.2. It requires the beta header `anthropic-beta: thinking-binding-controls-2026-08-01`; today the field without that header is a 400.